**Numbers worth memorizing for MCP tunnel operations**

A few figures decide how to read the output of a Claude Enterprise MCP tunnel. On a research preview tunnel, they apply from release 3.0.0.

**720h.** This value appears in the Docker Compose command that renews a server certificate issued by the setup component. Run it on the first host only, then copy the new certificate to any added hosts.

```bash
docker compose run --rm -T setup renew-cert --output=dir:/data --renew-before=720h
```

**30 days.** A certificate with more time left than this isn't renewed, and the log says `not yet due for renewal; skipping`. A real renewal logs `certificate renewal completed successfully`. Two other messages, `setup did not finish the change to a new CA` and `run init first`, ask you to run setup and then try the renewal again.

**About one minute.** A tunnel client that is refused at the tunnel's limit waits and keeps logging `relay authenticated`. The line that confirms the cause, `relay reports this tunnel at capacity`, appears only during roughly the first minute of that wait. Read the log without `--since` so that the line isn't filtered out.

**2/2.** On Helm, a pod that shows this under `READY` may still have an older capacity line in its log. That line needs no action.

**Version 3.** When cosign prints `no signatures found` during release verification, check that it is version 3 or later. Also confirm the public address on `us-docker.pkg.dev` and a digest that matches the MCP tunnel releases list, then verify again. For `tuf refresh failed`, allow `tuf-repo-cdn.sigstore.dev` or use another machine. Never install or run a chart or image that fails verification.